# Decision guide: Protocol Error or Tool Execution Error for an MCP tool?

A Model Context Protocol (MCP) server has two mechanisms for reporting a failed `tools/call`. This guide follows the error-handling text put forward in MCP proposal SEP-1303 (created 2025-08-05, status Final). The current MCP specification remains the authority for requirements.

A **Protocol Error** is a standard JSON-RPC error. A **Tool Execution Error** travels inside the tool result, marked with `isError: true`.

| What went wrong | Mechanism |
| - | - |
| The requested tool is unknown | Protocol Error |
| The server itself hit an error | Protocol Error |
| An API failure | Tool Execution Error |
| The arguments failed validation | Tool Execution Error |
| A business logic error | Tool Execution Error |

**Who receives each kind.** The MCP client intercepts Protocol Errors at the application level, so the model never reads them. Only Tool Execution Errors are forwarded to the model. If the message contains something the model could act on, such as the reason an argument was rejected, a Protocol Error would keep it out of sight.

**What about invalid arguments?** Under SEP-1303 they no longer belong with Protocol Errors. The proposal takes the "invalid argument" category out of that list and sends every tool argument validation failure through Tool Execution Errors. The two older labels, `invalid argument` and `invalid input data`, are combined into a single new category called `input validation errors`. A server author therefore does not need to decide whether a rejected value counts as a bad argument or as bad data, since both go into the tool result with `isError: true`.